Rotating a warehouse system's login for Claude is the last chore on a cold-storage operator's Friday list, yet the update comes back `400` with `cmek_not_ruled_out`. The developer wonders whether adding a fresh credential would get around it. It would not.

In the Claude Tag API (beta, Claude Enterprise organizations only), this code means that the organization may use customer-managed encryption keys (CMEK). It uses them, is approved for them, or has a setup in which Anthropic can't rule them out. The refused changes match those of `cmek_operation_unsupported`: adding a repository or plugin to a Bundle, and adding or updating a credential or domain entry. Adding a credential is on that list along with updating one. The developer's next step is to ask the Anthropic account team what the organization can change.